# Decision guide: choosing a value for `safeguards_storage`

The argument `inference_data_privacy.safeguards_storage` on the Terraform resource `anthropic_beta_workspace` (Anthropic Terraform provider) decides where the data that Anthropic's safeguards systems retain for a Workspace goes. Setting it requires `efs-2026-10-01` in `betas`.

**Should the data go to External Storage?** Choose `external` and name the storage in `external_storage_id`. Data goes there once the attach takes effect, which happens some time after the apply. Anthropic must have enabled the organization for External Storage first. If an existing Workspace can't change to `external`, create a new Workspace with that storage.

**Should there be no External Storage?** Choose `internal`. The data then goes to Anthropic's storage, or to the cloud provider's storage when the Workspace is on that provider's platform.

**Is the organization on zero data retention?** Three rules apply to it:

- `none` turns retention off and detaches the External Storage attached to this field.
- A change to `external` turns retention on.
- A change to `internal` must be made in the Console.

**Is leaving the argument out acceptable?** A new workspace then starts with `internal`, or with `none` under zero data retention. An existing workspace holds on to the value it already has.

The three forms are written as follows, and a configuration uses one of them:

```terraform
safeguards_storage = { external = { external_storage_id = "estrg_..." } }
safeguards_storage = { internal = {} }
safeguards_storage = { none = {} }
```